Building a form where hotel managers order a staff training manual from an agent, a developer needs to know which inputs the back end must collect so the agent works until the manual passes review.

On Claude Managed Agents (beta) that job is an outcome, defined by a `user.define_outcome` event with four fields. `type` is the string `"user.define_outcome"`. `description` is a string holding the task itself. `rubric` is required and carries the Markdown criteria that a separate grader scores. `max_iterations` is an optional integer that caps the revise loop (default 3, maximum 20).

```python
event = {
    "type": "user.define_outcome",
    "description": "Write a front desk training manual",
    "rubric": {"type": "text", "content": RUBRIC_MD},
    "max_iterations": 4,
}
client.beta.sessions.events.send(session_id=session.id, events=[event])
```

With this Python code, the form needs a task and a set of criteria, and the iteration cap can stay an advanced setting.